"Eligible" has a narrow meaning on the Claude Platform path where a vendor's customers (end customers) apply to Anthropic for zero data retention (ZDR): it means Anthropic approved the end customer. The word decides which of two required workspaces handles a request. Eligible end customers belong in the workspace with ZDR, and all others belong in the workspace with 30-day retention. Until approval arrives, every request an end customer makes to the models covered by the vendor's Platform Zero Data Retention terms goes through the 30-day-retention workspace.